**Jobber in the Claude marketplace**

Jobber is one of the plugins listed in the Claude marketplace, at claude.com/marketplace/plugins/jobber. Its purpose is to bring the business context held in a user's Jobber account into Claude. The tagline on the listing reads: "Get answers and take action with context from your Jobber account."

That tagline names two kinds of work, answering and acting. According to the listing, both extend across six areas of a Jobber account: clients, quotes, jobs, invoices, payments, and the schedule. The listing attaches one condition to the acting side, which is that users review and approve changes before they are made.

Four uses are suggested on the listing. A user can see what needs their attention, check who owes them money, plan upcoming work, or turn a customer email into a ready-to-review quote.

Below the description, the listing names the plugin's tools, 20 in all. Each tool name starts with a verb and ends with a type of Jobber record, as in get_invoice or search_jobs. Sorted by that opening verb, the tools fall into four groups:

- three create tools
- seven get tools
- seven search tools
- three update tools

The get and search groups together make up 14 of the 20 names, and the create and update groups make up the remaining six.